**An upgrade ticket that needs a second look**

A hotel chain's concierge bot, served through Amazon Bedrock on Claude Sonnet 5.5, condenses week-long guest chats without pausing them. Someone files a ticket to move it to Claude Sonnet 5.6.

The bot depends on background compaction, the Messages API beta (`compact-2026-09-04`) that builds a summary while the conversation continues on its full history. On Amazon Bedrock it covers eleven models: Claude Fable 5.1, Fable 5, Mythos 5.1, Mythos 5, Opus 5.5, Opus 5, Opus 4.8, Opus 4.7, Sonnet 5.5, Sonnet 5 and Haiku 5.5. Sonnet 5.6 isn't one of them.

The ticket's author may have been looking at Amazon Bedrock (bedrock-runtime), which has a separate list. That one includes Sonnet 5.6 but omits Mythos 5. The team can stay with one of the eleven or adopt bedrock-runtime for Sonnet 5.6.